Tunnel limits in Claude Enterprise apply to both installs during a certificate option change on an MCP tunnel. The first install, which is being replaced, and the second install, which uses the new option, each count toward those limits. For as long as the two are connected together, any request can go to either one of them.